To test a faster version of her Spanish conversation tutor, a developer runs all the old-version lessons first, deploys, and then runs a different batch on the new version with nothing cached. The new version looks slower, and the result means little.

A fair latency comparison on the Claude API has five conditions. The current setup and the changed one go in the same run, because latency varies with traffic load and time of day. They get the same tasks. The tasks are interleaved, alternating between versions instead of finishing one block before the other. The client making the calls sees what production sees. The prompt cache is warm. She reruns the test that way, with one lesson list for both versions, and she does not compare the outcome against any number recorded earlier.